Which model should a consultancy try when it produces a few strategy reports each month and cares most about how complete they are? Its developer wants the highest measured research score and needs to know the price.

In Anthropic's Messages API measurements on DeepResearch Bench II, which grades research reports against expert-derived rubrics, the top scorer was Claude Fable 5.1 at `high` effort, with 62.5%. The result covers the 44 tasks that every setting answered and the judge fully graded. Task by task, it finished 2.8 points above Claude Opus 5.5 at `medium` (95% interval 1.4 to 4.3) and 5.2 points above Claude Sonnet 5.5 at `high` (4.0 to 6.5).

The price was $6.10 per task, against $1.68 for Opus 5.5 and $1.13 for Sonnet 5.5. The developer can trial Fable 5.1 at `high` and decide whether those points justify the extra dollars per report.